**The nine ticket categories compared**

The ticket-triage skill, part of the customer-support plugin in Anthropic's anthropics/knowledge-work-plugins repository, sorts tickets with a taxonomy of nine categories. Each category has a description and a set of signal words, meaning words or phrases in a ticket that point toward it. The table shows a selection of those words.

| Category | What it covers | Some signal words |
|---|---|---|
| Bug | The product behaves incorrectly or unexpectedly | error, broken, crash, not working |
| How-to | The customer needs guidance on using the product | how do I, where is, configure |
| Feature request | The customer wants a capability that doesn't exist | would be great if, wish I could, any plans to |
| Billing | Payment, subscription, invoice or pricing issues | charge, refund, upgrade, downgrade |
| Account | Account access, permissions, settings or user management | login, password, SSO, locked out |
| Integration | Issues connecting to third-party tools or APIs | API, webhook, OAuth, sync |
| Security | Security concerns, data access or compliance questions | data breach, unauthorized, GDPR, SOC 2, vulnerability |
| Data | Data quality, migration, import/export issues | missing data, incorrect data, duplicates |
| Performance | Speed, reliability or availability issues | slow, timeout, latency, down, degraded |

Some neighbors in the table are worth separating. Both Security and Data mention data, but data access falls under Security, while data quality, migration and import/export fall under Data. Account and Integration both involve connections of a kind: SSO is listed as a signal word for Account, and OAuth is listed for Integration. A ticket about a slow, degraded or unavailable service matches the Performance description, whereas Bug is defined by incorrect or unexpected behavior.